**Matching team security goals to Claude Code features**

A team adopting Claude Code should train its members in security best practices and distribute approved permission configurations by way of version control. Other goals map to specific features. Enforcing the organization's standards calls for managed settings, and watching how Claude Code is used relies on OpenTelemetry metrics. When the concern is that settings might be altered while a session is running, the tool for auditing those changes or blocking them is a `ConfigChange` hook.